Priya, an integration engineer, is setting up an HTTP client for her company's internal tooling. Before she writes any code, she wants to know what kinds of session data she can request from the Claude Compliance API and which request methods her client has to support.

The Sessions endpoints sit under `/v1/compliance/apps/sessions` and cover two kinds of sessions, local and remote. There are five endpoints, and every one of them uses GET, so her client needs only that method for this group:

```
GET /v1/compliance/apps/sessions/local
GET /v1/compliance/apps/sessions/local/{local_session_id}
GET /v1/compliance/apps/sessions/local/{local_session_id}/messages
GET /v1/compliance/apps/sessions/remote
GET /v1/compliance/apps/sessions/remote/{claude_remote_session_id}/messages
```

Three of these deal with local sessions: a list, a single session and a transcript. The other two deal with remote sessions, which are Cowork sessions running in Anthropic-managed cloud environments: a list and a transcript.